Text placement in a tool-result message follows one rule in the Claude API: every `tool_result` block (the output of a tool Claude called) comes first, and any text content comes afterward. This is one of two formatting rules that keep parallel tool use, Claude calling several tools in one response, working. The second is that all results go back in a single user message. Schematically, the content order is:

```text
tool_result for toolu_01
tool_result for toolu_02
text content, if any
```